A count of zero findings is not enough to conclude that a Claude Security scan in GitHub Actions came back clean: Anthropic's CI documentation for the plugin warns that `findings=0` alone does not show it. That number is one of five counts of the findings in the verdict, alongside `critical`, `high`, `medium` and `low`. A sixth key, `verdict`, says `pass` or `fail`. The action writes all of them as `key=value` lines to `$RUNNER_TEMP/claude-security-verdict`.